**`pane:grow` and `pane:shrink` in Claude Code**

`pane:grow` and `pane:shrink` are Claude Code keybinding actions that resize a pane drawn by a mod. Both apply in the `Pane` context, meaning the pane has keyboard focus. `pane:grow` gives the pane more room and has two default chords, Ctrl+X Left and Ctrl+X Up. `pane:shrink` gives it less room and defaults to Ctrl+X Right and Ctrl+X Down. The dimension that changes depends on placement: width for a pane beside the transcript, height for a pane above the prompt.